A unit test at a drone survey company asserts that each login event sits in exactly one bucket: personal to the member, or duplicated to subsidiaries. The test fails for three event types.

The assertion is wrong for the Compliance API Activity Feed. `magic_link_login_succeeded` (email link), `social_login_succeeded`, and `user_logged_out` belong in both buckets. They are account-level activities, meaning they belong to a member's account, have a `null` `organization_id`, and are recorded only for members on a domain that the parent organization has verified. They are also among the types that the feed copies to linked organizations.

Single sign-on events differ. The `sso_login_*` activities are not account-level, though `sso_login_succeeded` and `sso_login_failed` are copied. The developer replaces the single bucket with two independent flags per type, one for account-level and one for copied.